**Why all the caution about marking something "filed"? It's only a status in a YAML file.**

The caution exists because the register entry doesn't change the real deadline. The portfolio skill in the ip-legal plugin of Anthropic's claude-for-legal repository gates the recording of four kinds of action as "filed": a §8 declaration, a §9 renewal, a patent maintenance fee payment and an international annuity.

The warning shown to users whose Role is Non-lawyer names three ways the record can be wrong: a missed due date, the wrong entity size or the wrong specimen of use. In those cases, in the skill's words, "the deadline doesn't move, and the asset can still lapse."